**Every upload is rejected as unsupported**

Mei maintains a Python MCP server behind a photo studio's Claude connector. Her tool turns away every file, claiming that the caller can't send one, even though the call declares that it can. Her check reads `if declared.get("upload"):`, where `declared` holds the settings that the call declares for the extension.

The cause is Python's handling of empty dictionaries. Claude's file transfers use the experimental MCP extension `io.modelcontextprotocol/files` (File Uploads and Downloads, where breaking changes are expected). A call that supports uploads declares `"upload"` with the value `{}`, and `{}` is false in Python. The fix is to test the value's type:

```python
can_upload = isinstance(declared.get("upload"), dict)
```

Now `can_upload` is `True` for `{"upload": {}}` and `False` when the key is missing. This check works with the low-level `Server` in `mcp` 2.3.0, the Python version tested for uploads.